How an application receives Claude's final answer decides whether a JSON schema will make it faster. An agent that delivers its answer by calling a custom tool that constrains the output, as the Claude Cookbook's desk agent does, has no time left to gain from one. An application that gets free text, with an introduction to skip or content to parse, does gain. For that second case, send a stable schema in `output_config.format` and use the Claude API's structured outputs feature.